Passing `--admin` to `ant auth login` turns a Claude Platform `ant` CLI sign-in into an admin sign-in by requesting the `org:admin` scope on top of the scopes a sign-in already asks for. A usual sign-in works in one workspace, while an admin sign-in can make changes across the organization. If the attempt fails with `This organization doesn't allow signing in without an API key`, rerun the sign-in commands with this substitution:

```bash
ant auth login --profile admin --scope "org:admin"
```

A token obtained that way can manage the organization but can't call Claude.